A tooling admin named Sofia saw duplicate rows in a log that a Claude Code hook writes by calling an MCP server. The duplicates lined up with moments when that server restarted.

Claude Code 2.1.354, released December 21, 2026, changed how `mcp_tool` hooks react when their server restarts or its connection keeps dropping. They used to block; the release made them retry, so they may run twice. Sofia should make the server's tool tolerate a repeated call. To have the hook block if the retry also fails, she adds:

```json
"onFailure": "block"
```

She also maintains managed `PostToolUse` hooks that rewrite tool output, and the same release touched those. A failed tool call was changed to stay an error when such a hook rewrites its output, so a managed hook can't turn a failure into a success.